**Public or private, token or none: a comparison for Claude Managed Agents**

The `authorization_token` field on a `github_repository` resource is optional in Claude Managed Agents (beta, header `managed-agents-2026-04-01`). It holds the GitHub token used to clone the repository and push to it. What happens without it depends on the repository's visibility.

| Repository mounted with no token | Result |
| --- | --- |
| Public | The clone succeeds and the agent can commit locally in it, but `git push` fails. |
| Private | The session is created, and then the clone fails. |

Both failures arrive later than the create call. With a private repository, the developer holds a session whose clone did not complete. With a public one, the work can proceed as far as commits and stops at the push.

Once a token is needed, the planned actions set its scope:

| What the agent does | Scope required |
| --- | --- |
| Clones a private repository | `repo` |
| Creates pull requests | `repo` |
| Reads issues | `repo` (private) or `public_repo` |
| Creates issues | `repo` (private) or `public_repo` |

Consider two jobs. An agent that reads and files issues on a public project can work with `public_repo`. An agent that opens pull requests on that same project needs `repo`, because pull request creation lists no narrower option.

In every case the recommended credential is a fine-grained personal access token that grants only the minimum required permissions. Tokens with broad access to your GitHub account should be avoided.